A phone number can be portable and still not have moved to the new carrier. This situation falls under inbound number porting, which means bringing a number over from a different carrier. The Telnyx AI plugin in the Claude marketplace on claude.com provides an offline Telnyx diagnostic for this case, under the skill name telnyx-porting-in.